**Q: If Anthropic ever preserves something outside our encryption key, how would we find out? I'd also like to know whether we're told why.**

Look in the Compliance API Activity Feed. For every instance in which Anthropic preserves records outside your customer-managed encryption key (CMEK), a corresponding event is generated there. The event carries a reason code that conveys the purpose of the preservation, so you learn both that it happened and why. Such preservation, under Anthropic-managed encryption, is limited to three narrow cases: records Anthropic must retain by law, exigent risk of serious harm, and violations of Section D.4 of the Commercial Terms of Service or equivalent terms in another applicable agreement with Anthropic.